**Who do I ask for a `read:org_audit` key, and how far will it reach?**

*I'm an engineer with no owner role. Our parent organization has three linked orgs.*

Ask the primary owner. Nobody else can create a Claude Enterprise Admin API key with `read:org_audit`, the read-only scope meant for security audits. An organization owner can't do it for you, because that role can select only Compliance API scopes, on a key for its own organization.

As for reach, a new key with `read:org_audit` covers just the organization it is created in. It won't span all three linked organizations, so tell the primary owner which organization you need to audit before the key is created.